A mobile game studio runs player support through a cheerful mascot persona built on Claude. The developer expects some players to craft trick messages to make it say offensive things for screenshots. He also needs the mascot's voice to last through hour-long troubleshooting chats.

These are two separate guardrails. Attempts to exploit model vulnerabilities to produce inappropriate content are called jailbreaks. Methods for mitigating them in a Claude support chatbot include harmlessness screens and input validation, so the studio would add these to its handling of player messages.

The mascot's voice is a matter of output consistency. Increasing output consistency prevents Claude from shifting style or stepping out of character, including during long, complex interactions. Both measures are extra steps on top of Claude's inherent resilience to misuse and inappropriate responses, and Anthropic provides guidance on mitigating jailbreaks and on increasing consistency.